Needing both Anthropic's built-in agent tools and your own MCP (Model Context Protocol) tools doesn't require two agents in Claude Managed Agents (beta). One TypeScript definition lists `agent_toolset_20260401` next to `mcp_toolset`. Below, both web tools are disabled, since they should be on only for jobs that need the web. The `auto` policy may pause calls for approval, and paused calls should never all be answered `allow`.

```typescript
const agent = await client.beta.agents.create({
  name: "Inventory Agent",
  model: "claude-opus-5-6",
  mcp_servers: [
    { type: "url", name: "inventory", url: "https://inventory-mcp.example.com/sse" },
  ],
  tools: [
    {
      type: "agent_toolset_20260401",
      default_config: { enabled: true, permission_policy: { type: "auto" } },
      configs: [
        { name: "web_fetch", enabled: false },
        { name: "web_search", enabled: false },
      ],
    },
    { type: "mcp_toolset", mcp_server_name: "inventory" },
  ],
});
```